An auction house drafts lot descriptions for a two-thousand-item estate sale, and the cataloguer wants a kill switch for the moment she spots a wrong consignor name. The developer has tried several client events in turn, hoping one of them ends the batch.

The batch is a dynamic workflow run in Claude Managed Agents (beta): work the agent started and split across many threads. No event the client sends ends such a run. That includes `user.interrupt`, which can stop the agent's current turn but ends no run.

The kill switch has to go through the agent. It sends a `user.message` with the request in plain words:

```text
Stop all of your workflow runs now.
```

The app then watches for each run's `workflow_run.status_ended` event. A run stopped this way carries `result.type: "stopped"`, which is what the cataloguer's screen should wait for before showing the batch as ended.